**Moving heavy traffic from Claude Opus 5.5 to Claude Opus 5.6**

Plan a large cutover on the Claude API in stages. The two models, Claude Opus 5.5 and Claude Opus 5.6, fall under the same rate limits, custom ones included, which might suggest that an instant switch is safe. One limit is not shared, however. Claude Opus 5.6 carries a separate ramp limit, and that is why high-volume workloads should migrate gradually.